The Messages API doubles as a testing step for Claude's Message Batches API. A batch entry's `params` object holds standard Messages API parameters, so the same request shape can be tried there before the batch is created. This check is recommended because batches validate `params` asynchronously. A validation error is returned only when processing of the entire batch has ended, not while the create call is being answered.